A small business in Malaysia that needs double-entry bookkeeping, invoicing, stock, payroll and SST in its accounting software is the kind of customer Taokeh is built for. Those five areas are what Taokeh's listing in the Claude marketplace names when it describes the product, whose accounts are held at taokeh.my.